To get a finished packing checklist onto disk, a moving company's back-office script asks its agent to repeat the whole file in a chat message and then stitches the text together. The developer would rather fetch the file itself.

Files that belong to a Claude Managed Agents session (one run of an agent) can be downloaded by ID. In the Ruby SDK, first list the session's files, which takes the session ID as `scope_id` and the `managed-agents-2026-04-01` beta. Then pass a file's ID to `client.beta.files.download`.

```ruby
files = client.beta.files.list(scope_id: "sesn_abc123", betas: ["managed-agents-2026-04-01"])
content = client.beta.files.download(files.data[0].id)
File.binwrite("output.txt", content.read)
```

Here `files.data[0].id` picks the first listed file. Calling `read` on the returned `content` yields the data, and `File.binwrite` saves it locally as `output.txt`.